**Do the redirect rules get stricter while Anthropic is reviewing a Sign in with Claude app? I'm mid-review and wondering if my existing callbacks now need verifying too.**

They get stricter for edits, but your existing callbacks are unaffected: redirect URIs that are already registered need no proof.

While a Sign in with Claude OAuth app (a beta feature) is under review, any redirect URI change requires the homepage to be on a proven domain, meaning one verified with the DNS TXT record from the Claude Console. That includes removing or reordering URIs. Each new URI must be on a proven domain as well, unless it's local, that is, on `localhost`, `127.0.0.1`, or `[::1]`. Even a new local URI needs the proven homepage during the review.